**Claude async tools: I already answered a call with `status: "running"`. Job's done. How do I deliver the outcome?**

Send another `tool_result` on the Messages API with the same `tool_use_id`. Success carries the output and omits `status`; failure carries the error text and `"status": "failed"`. In Python, with `running` mapping tool use ids to futures, wait for the first to finish and then gather every finished one:

```python
futures.wait(running.values(), timeout=seconds, return_when=futures.FIRST_COMPLETED)
results = []
for tool_use_id, future in list(running.items()):
    if future.done():
        del running[tool_use_id]
        error = future.exception()
        if error is None:
            results.append({"type": "tool_result", "tool_use_id": tool_use_id, "content": future.result()})
        else:
            results.append({"type": "tool_result", "tool_use_id": tool_use_id,
                            "content": f"{type(error).__name__}: {error}", "status": "failed"})
```

`futures` comes from `concurrent`. In a real loop, also name the work, such as the package, in the error text.